Both `"claude-haiku-5-5"` and `"claude-sonnet-5-6"` belong to the current generation of Claude models, and they are the ids to use in Claude API Go code when a cheaper tier than the default Claude Opus 5.6 is wanted. Either one is passed to the Go SDK as a plain string in the `Model` field of `anthropic.MessageNewParams`.

```go
params := anthropic.MessageNewParams{
    Model:     "claude-haiku-5-5",
    MaxTokens: 16000,
    Messages: []anthropic.MessageParam{
        anthropic.NewUserMessage(anthropic.NewTextBlock("Translate 'hello' into Spanish.")),
    },
}
```